**If Claude Platform on AWS covers every commercial region, does one workspace span all of them? And at what point do I get to create it?**

Those are two separate facts. All AWS commercial regions are supported by Claude Platform on AWS, yet any given workspace is bound to a single AWS region. Set `AWS_REGION` to that region when you configure the SDK client.

Creation happens in the AWS Console, after you have completed account setup. Once the workspace exists, its ID is shown in two places: under **Workspaces** in the Claude Console, and in the **Workspaces** section of the AWS Console service page.